**Where Claude Cowork finds inputs and saves controls drafts**

When Claude Cowork finishes a process narrative, a risk and control matrix (RCM) and a flowchart, it saves them in the same place it read its inputs from. Those inputs are your system screenshots, RCM template, last year's narrative and walkthrough notes, gathered in a single local folder. Granting Claude access to that folder in the Claude desktop app makes it the working folder.